When a request to delete a Plugin installation setting fails with HTTP 403, the response body's `error.details.error_code` field is the place to look for a specific code. Any Claude API method can return the general HTTP errors, and Remove Plugin Installation Setting, which belongs to the Plugins API for Claude Enterprise organizations, lists one code of its own in addition. That code, paired with status 403, is `sandbox_egress_restricted`.